A franchise-analytics dashboard serves 30 bakery shops, each with its own point-of-sale key. The developer loops over the shops and saves every key under `POS_API_KEY` in one store. The second save fails with a 409.

Two rules of Claude Managed Agents vaults (the platform's credential store) apply here. First, each active credential needs a key that is unique within its vault: `secret_name` for environment-variable credentials and `mcp_server_url` for MCP credentials. A duplicate returns 409. Second, a vault holds a maximum of 20 credentials, so renaming the keys per shop would still not fit 30 of them into one vault.

Because uniqueness is checked per vault, one vault per shop solves both problems. Each vault can reuse the name `POS_API_KEY`, and the app passes that shop's vault in `vault_ids` when it creates the session.